A woodworker who sells handmade furniture and films his builds posts in bursts, then goes quiet for weeks. He also has little idea which of his posts people respond to. Looking through the Claude Marketplace, he wants to know whether a social media plugin is meant for a one-person operation like his or only for larger teams.

Buffer's listing in the Claude Marketplace names its intended users directly. It says Buffer is "Built for small businesses, creators and marketing teams who want to post to social consistently and get better insights into their content." By Buffer's own description, he fits two of the three groups, as a creator and as a small business. The two goals in that sentence, consistent posting and better insight into content, match his two problems. Buffer covers planning, scheduling and analysis of social media posts.